**`deleted` on screen doesn't mean the sandbox pod has stopped**

Seeing `deleted` in the terminal is not confirmation that sandbox code has ended. When you remove a self-hosted Claude Managed Agents sandbox pod on Kubernetes, `kubectl` prints that word early, and the old pod may keep running for as long as the command hasn't returned. A new pod appearing afterward can be a replacement. One flag to leave off the delete is `--force`, whose effect is to hide the pod from view without stopping it.